**`display: "updates"` returns a 400 on Claude Fable 5.1. Typo on my end?**

Probably a missing beta. The thinking setting `display: "updates"` requires the `thinking-display-updates-2026-08-18` beta. When it's absent, the Claude API responds with a 400 `invalid_request_error`, the same error an unknown `display` value produces, so a correctly spelled value can look like a typo.

Once the beta is sent to a supported model such as `claude-fable-5-1`, the rule for reading responses is simple: every `thinking` block that has text is a progress update, meaning a short note Claude wrote before a tool call. Your code can display the non-empty `thinking` blocks as status lines and skip the empty ones.